# Pre-launch checklist for a Claude Managed Agents session

Run through these checks before the first real session of an agent on Claude Managed Agents. Each one concerns vaults (the store for the credentials an agent uses), skills (reusable, filesystem-based expertise) or request headers.

1. **Confirm the beta header.** Creating an agent uses `managed-agents-2026-04-01`. Calls to the separate Skills API, which manages custom skill definitions, need no beta header, because that API is out of beta.

2. **Match credential types to the environment.** If the sandbox is self-hosted, don't plan on `environment_variable` credentials. Their secret is substituted into outbound requests at egress, they require Anthropic-managed egress, and self-hosted sandboxes don't support them.

3. **Put `vault_ids` in the create request.** The vaults for a session are chosen when the session is created. A session update that sets `vault_ids` is rejected as not yet supported, so an update can't repair a forgotten vault.

4. **Exercise every credential in a trial session.** A vault stores what you give it and checks nothing until session runtime. An invalid credential produces an authentication error or a downstream error in the session. The session continues after emitting it, so look for the error itself instead of waiting for the run to stop.

5. **Check how each skill gets to the agent.** There are two routes. A skill is either attached through the agent's `skills` array or loaded from a GitHub repository mounted on the session. For a skill that should come from a repository, confirm that the session actually mounts that repository and that the skill sits in `.claude/skills/<skill-name>/` at the repository root.